The Sourcegraph connector for Claude, which connects Claude to Sourcegraph's code intelligence APIs, provides 13 tools. Its Claude marketplace listing gives them in alphabetical order:

```
commit_search
compare_revisions
deepsearch
deepsearch_read
diff_search
find_references
get_contributor_repos
go_to_definition
keyword_search
list_files
list_repos
nls_search
read_file
```

The list opens with `commit_search` and closes with `read_file`.